# One message, two moments: “Couldn’t verify access”

Anthropic's Verification Portal for Claude Platform shows “Couldn’t verify access” both while you link a cloud account and when you refresh one that is already linked. The action that triggered the message tells you how to respond.

| | While linking | On refresh |
| --- | --- | --- |
| First explanation to consider | The cloud is still applying the setup, which can take a minute | Access was removed, never set up, or set up in a way that the portal no longer accepts |
| State of the account | Verification hasn't succeeded yet | The link stays in place |
| First move | Pause for a minute, then click **Try again** | Grant the access again |

## While linking

If the retry fails as well, read the likely causes that the portal lists beneath the message and test them one at a time. **Back to instructions** returns you to the setup.

## On refresh

Suppose that a Google Cloud project linked months ago now fails its refresh. The repair reuses the linking flow:

1. Go to **Linked accounts** and click **Link account**.
2. Enter the same account. The page lists a number for the Google Cloud project, but the value to enter is the project ID.
3. Run the setup that the portal displays.
4. Click **I’ve granted access**, followed by **Verify**.

The same steps apply to an AWS account or an Azure subscription. One interruption is possible along the way: clicking **Next** can produce “Account limit reached”. In that case, contact Anthropic support and explain that this account is already linked.